**Adding a fifth or tenth fallback model: allowed, with a pricing condition**

Nothing caps the number of models that a Claude SDK can try after a refusal, and no model is barred from the lineup. Cost is the thing to check before adding one. A retry answered by a model that isn't among the permitted fallback models gets no credit and is charged that model's normal price. The lineup in question is the fallback list of the beta client-side refusal fallback middleware.